**Optional Arguments with Defaults**

Optional Arguments with Defaults is an argument-handling pattern for Claude Code slash commands in the advanced-workflows reference of the command-development skill, part of Anthropic's plugin-dev plugin. It uses shell-style default syntax on positional arguments. In the template, `${1:-staging}` makes the environment default to staging and `${2:-latest}` makes the version default to latest when those arguments are missing.

```markdown
---
description: Deploy with optional version
argument-hint: [environment] [version]
---

Environment: ${1:-staging}
Version: ${2:-latest}

Deploying ${2:-latest} to ${1:-staging}...
```